# Worked example: tidying a project folder with Claude Cowork

Priya, a Max plan subscriber, keeps the Claude Desktop app open on her Mac so Claude can reach her local files. She asks Claude Cowork to summarize a folder of meeting notes and remove duplicate drafts. The mode is "Automatically approve" (Auto).

**Planning.** Claude analyzes the request, makes a plan, and divides it into subtasks: reading notes, finding duplicates, and writing the summary. Code and shell commands run in an isolated environment on Anthropic's servers. Where it is appropriate, Claude coordinates workstreams in parallel, and on complex tasks several sub-agents may work simultaneously.

**Following along.** Progress indicators show each step, and Claude surfaces its reasoning. Priya opens the same session on her phone and redirects it to group the summary by month. She could also answer Claude's questions there, or step away until it finishes.

**A blocked action.** In Auto, Claude doesn't ask about every step. It reviews actions for safety problems such as data exfiltration or prompt injection, except for connector tools set to "Always allow," and it blocks what it determines to be unsafe. The check can miss risky actions. If one of Priya's steps were blocked, Claude would look for a safer route or pause and ask her. Repeated blocks would send it back to requesting permission for each step.

**Deletion.** Permanently deleting files needs Priya's explicit permission. A prompt appears, and Claude removes the duplicates only after she selects "Allow."

**Delivery.** The finished summary arrives in the session, where she previews and downloads it.